A backend developer keeps his own tool directory at the front of his shell's search path and launches Claude Code from that terminal. His team's administrator asks whether the company's hooks inherit that setup or get a clean one.

They inherit it. According to the README of sec-default, Claude Code's security mod for organizations, a person still decides the environment Claude Code starts in. `PATH`, `LD_PRELOAD` and `CLAUDE_CODE_SHELL_PREFIX` are theirs to set before launch and in their own settings files. A managed hook, one the organization defines, starts from that environment like every other child process. The mod's pins concern writes a person's plugin makes with `$.env.set`. If the administrator's hooks rely on particular variables, the organization pins them by setting them in managed `env`.